**Q: I assume we should tell banking customers outright when they're talking to an AI agent and not a person. Correct?**

Correct, and that is the first of three steps Anthropic suggests for earning customer trust in its article "Building AI agents for financial services," published October 30, 2025. The article advises institutions to:

- make it clear when customers are interacting with an AI agent versus a human
- explain what the agent can and cannot do
- provide straightforward pathways to human specialists when needed

According to the article, this clarity builds confidence and encourages broader adoption of AI-assisted services. It treats trust-building as something that matters as much as technical deployment.